**Troubleshooting: self-hosted Claude Managed Agents is not healthy after adding email on Docker Compose**

**Symptom.** You added SMTP settings for risk detection alerts, recreated the container, and `docker compose ps cma-server` doesn't show `healthy`.

**First step.** Read the logs:

```bash
docker compose logs migrate cma-server
```

**Check for a duplicate `console` section.** Pasting a block that includes `console:` into a settings file that already has one leaves two sections, and the server won't start that way. Keep the original section and move `url` into it.

**Check how you restarted.** The command is `docker compose up -d --force-recreate cma-server`. Run it from a terminal that has no `ANTHROPIC_`, `CMA_`, `SSL_CERT_` or proxy variables set. If the stack was started with a `COMPOSE_FILE` value or with `-f` options, use the same ones again.

**Related symptom: the server is healthy but you doubt that email is active.** Look in the startup log for this line, which confirms that the servers use the email settings:

```text
risk detection digest email: on
```

If it's missing, make sure you edited the right file. A quickstart that uses the mock sign-in provider takes its email settings from `compose.config.oidc.yaml`.

**Review the password line too.** In `.env`, the value belongs in single quotes, as in `CMA_MAIL__PASSWORD='your-password'`. Each single quote within the password must appear as `\'`. A trailing backslash isn't allowed, and neither is a backslash directly ahead of a single quote, so a password with either needs to be changed.